**Worked example: organization webhooks and logs when a CMEK key can't be used**

A team on Claude Platform has attached a customer-managed encryption key (CMEK), its own key for encrypting stored data, to its Default Workspace. It has also registered an endpoint with organization webhooks (beta), which stay available on the Claude API under CMEK.

**Which key covers each webhook field**

| Field | Key |
| --- | --- |
| Name | Customer's key |
| Description | Customer's key |
| Signing secret | Customer's key |
| Endpoint URL | Anthropic's key |
| Event types | Anthropic's key |
| Any other field | Anthropic's key |

The first three rows hold because the Default Workspace uses a key, which is the condition for covering those fields.

**What happens when the key becomes unusable**

Suppose Anthropic can't use the Default Workspace's key for an afternoon. During that time, organization webhook endpoints that depend on the key lose their events, so the team should expect a gap in what its endpoint received.

Logging is arranged differently. The Activity Feed, audit logs, and telemetry network traffic such as OpenTelemetry are all held under Anthropic's key. The purpose is to let a customer maintain compliance even if its own key can't be used. The settings of an OpenTelemetry destination, including its name, endpoint URLs, and request headers, are also under Anthropic's key. Request header values are write-only, and no API response returns them.